How AI is actually being used in the economy is something Anthropic measures, and the name of that measurement is the Anthropic Economic Index. A question such as which occupations use AI the most falls within its subject. Anthropic makes the index's full datasets freely available on its website and also offers a connector in claude.ai for exploring the index by asking Claude.